Stiffness scaled as t³ from `wall_thickness` is a calculated number, but it is not a simulation or test result, and it is not a person's opinion. A trade-study score of this kind must not be allowed to pass for either one, so its formula and inputs are printed next to it and it receives its own label. That label is `estimate`, and the rule for applying it belongs to the trade-study-report skill in Anthropic's Claude for Manufacturing plugin.